**Q: Hi! I need to attach a query string value, a body field and a custom header that aren't documented, all on one Claude call from PHP. Is that three different mechanisms?**

It's one mechanism with three options. The Anthropic PHP SDK's `RequestOptions::with()` takes `extraQueryParams`, `extraBodyParams` and `extraHeaders`, each an associative array, and you pass the result as `requestOptions:` on a call to any endpoint:

```php
use Anthropic\RequestOptions;

$message = $client->messages->create(
    maxTokens: 1024,
    messages: [['role' => 'user', 'content' => 'Hello, Claude']],
    model: 'claude-opus-5-6',
    requestOptions: RequestOptions::with(
        extraQueryParams: ['my_query_parameter' => 'value'],
        extraBodyParams: ['my_body_parameter' => 'value'],
        extraHeaders: ['my-header' => 'value'],
    ),
);
```

Spell keys the way the API does, such as `max_tokens`. The SDK also lets you read undocumented properties on responses.